**Q: I've always treated `system` as top-level only, so when a customer switches language I rewrite it and accept the cache miss. Is that still necessary?**

Not on current models. Rewriting the top-level system prompt in a Claude API request invalidates the system and messages caches. Keep it unchanged and append the new instruction to `messages` as a system-role message, which sits after the cached prefix:

```json
{"role": "system", "content": "The customer switched to Spanish. Reply in Spanish from now on."}
```

No beta header is involved. The form works on Claude Opus 5, Opus 5.6, Opus 5.5, Opus 4.8, Fable 5, Fable 5.1, Fable 5.2, Mythos 5, Mythos 5.1, Mythos 5.2, Sonnet 5.6, Sonnet 5.5 and Haiku 5.5, so check that your model is on that list.